**Q: When I run `mcpdo daemon stop`, are requests that are still running cut off immediately? And do I have to clean up files afterwards?**

A clean stop of `mcpdod`, the background daemon that holds connections for the MCP Inspector v2 mcpdo tool, is orderly. The daemon refuses new work, and requests already in flight get a short grace period. Every connection that the daemon holds is closed. You have no socket, token or lock to tidy by hand, because the daemon removes all three itself: `mcpdod.sock` (Unix only), `mcpdod.token` and `mcpdod.lock` in the daemon directory. The grace period is brief, so let a long request finish first if you need its result.